Whether a page is an impersonation, whether it is malware, and whether it is attempting a prompt injection (an effort to hijack the agent through the page's content) are three things worth checking before an agent touches it. A checkpoint evaluating exactly these questions was being implemented as of July 22, 2026, according to an Anthropic article, with the level of trust scored at the precise moment the agent reaches out to the internet. The company doing this was Outtake, and the agent was its Claude-based cyber investigator, the Recon Agent.